**Answering questions while scores are still coming in**

A developer tuning a Claude-powered app may want to discuss the previous round's failures while a multi-hour eval works through its cases. The `/claude-api hillclimb` workflow allows this by taking the runner out of the foreground without handing it to an `Agent` subagent. The session stays responsive and is notified once the process exits. The mechanism is a single `Bash` call on the eval command itself with `run_in_background: true`, which suits interactive sessions and SDK sessions that stay open, but not one-shot `-p` runs.